A warning that no remote policy applies, shown in an interactive Claude Code session or in Claude Desktop's Code tab on a first launch, means the fetch of server-managed settings from Anthropic failed and there was no cached copy. The session is running on endpoint-managed settings only, the ones deployed to the device. An administrator who would rather have Claude Code exit in this situation than run without server policy sets `forceRemoteSettingsRefresh` in an endpoint-managed source.